**Q: To get the second batch of results from the Claude Code Usage Report, do I just send `page=2`?**

No, `page` is not a page number. The Claude API's beta endpoint `GET /v1/organizations/usage_report/claude_code` paginates with cursors. Its response object, `BetaClaudeCodeUsageReport`, has three fields:

- `data`: the array of usage records for the requested date.
- `has_more`: true if more records exist beyond the current page.
- `next_page`: an opaque cursor token, or null if no more pages are available.

Copy the `next_page` value from one response into the optional `page` query parameter of the next request:

```bash
curl -G https://api.anthropic.com/v1/organizations/usage_report/claude_code \
    -H 'anthropic-version: 2026-10-21' \
    -H "Authorization: Bearer $ANTHROPIC_API_KEY" \
    -d 'starting_at=2026-07-01' \
    -d 'page=page_MjAyNS0wNS0xNFQwMDowMDowMFo='
```

Because the token is opaque, pass it back exactly as received. Stop when `next_page` comes back null.